**Container resources for the Claude Agent SDK**

The baseline allocation for a self-hosted Claude Agent SDK agent (TypeScript or Python) is 1 GiB of RAM, 5 GiB of disk, and 1 CPU per agent. These figures are a reasonable starting point for a freshly started instance, and they describe an agent that has done little work yet. Memory usage climbs as a session gets longer and as the agent uses more tools. The final container size should therefore reflect the session lengths and the concurrency that the deployment actually needs, not what an idle agent consumes.